Everyday tools including cmd, PowerShell, git, node and whoami run when the Anthropic Sandbox Runtime (srt) is configured with `windows.backend: 'mxc'`, according to its README. Such commands can reach nothing on the network but the proxy, can read the system drive apart from the deny-list, and can write only to `allowWrite` paths and to the host's temp folder by its full path. Environment variables get credential masking, and `allowRead`/`allowWrite` can be set per command. These are the working features of the experimental MXC backend.